On a train with patchy Wi-Fi, a backend developer pastes the one-line Claude Code installer into his terminal:

```bash
curl -fsSL https://claude.ai/install.sh | bash
```

It stops with `curl: (56) Failure writing output to destination`, and he wants to know what went wrong before he tries again.

The command has two halves: curl downloads the install script, and the pipe hands it to Bash to execute. This message, and its relative `curl: (23) Failure writing output to destination`, says that Bash never got the whole script. The number in parentheses is curl's exit code, and it narrows the cause. Code 56 points to the download, which was interrupted. Code 23 means curl had received data but couldn't write it to the pipe, usually because Bash exited early. His 56 tells him the transfer broke partway.